**Q: Was saving analysts' time the main reason Stairwell cared about Claude's summaries?**

Ben Smith, Stairwell's VP of Engineering, said it wasn't: "It's not about saving time but making the tool accessible to a wider audience." In Anthropic's case study on the cybersecurity company, he described the earlier output this way: "We used to produce a list of results that only an expert in security with 20 years of experience could understand. But anyone else would need training and time to digest." The case study says Claude now helps summarize technical security data into clear insights that any security professional can understand and act on, which helps organizations build more capable security teams.